Microsoft Entra Privileged Identity Management (PIM) can block deployment of Claude for Outlook. The Integrated apps page of the Microsoft 365 Admin Center does not recognize admin roles activated through PIM, so the deployment fails. Microsoft lists this as a known issue with tracking ID 11126536. To work around it, deploy from an admin account that has the required role assigned as permanently active rather than PIM-eligible. Individual users are still able to install the add-in themselves.